# Worked example: accounting for a run with subagents in the Claude Agent SDK for TypeScript

A developer runs an agent that hands part of a code search to subagents, which are agents started through the Agent tool. She wants to know what the run cost and what each subagent did.

**Step 1: pick the cost field.** Her first attempt reads `usage` from the stream-json result. Version 0.3.223 documented why that is the wrong field: `usage` covers only the main loop and is reported per turn. `modelUsage` is cumulative, covers all query-pipeline calls, and is the field for cost accounting, so she switches to it.

**Step 2: record each subagent as it starts.** She listens for `task_started` events. Version 0.3.238 added `is_backgrounded` and `spawn_depth` to these events for subagent tasks. Background Bash tasks carry `is_backgrounded` too, so she does not treat that field as proof that a task is a subagent.

**Step 3: read token detail from the Agent tool.** The Agent tool's result type is `AgentOutput`. Version 0.3.228 began carrying `usage.output_tokens_details` through in those results, and she logs it next to each subagent's entry.

**Step 4: parse MCP results from subagents.** One subagent calls an MCP tool whose result carries `_meta`. Version 0.3.232 changed such `tool_result` frames to emit `tool_use_result` as `{ content, _meta }` in place of a bare value. Main-loop frames have that same shape, so she reuses her existing parser.